**Keeping an agent from weakening its own check**

When Claude is repairing code, the tests that judge the repair have to stay out of its reach, because an agent must not be able to loosen the check applied to its own fix. There are two ways to achieve this in Claude Academy's AI-native SDLC playbook. A reviewer can read the diff and turn down any change that touches a test. Or the restriction can be automated, so that edits to test files are blocked while a fix task is underway. The mechanism for that blocking is a hook.